**Q: Our Zoom webhook endpoint passed validation when we set it up. Does Zoom ever check it again, and could it turn the webhook off on us?**

Both can happen, according to the webhook server example in the Zoom plugin, found in the `partner-built` folder of the anthropics/knowledge-work-plugins repository. It says that Zoom revalidates webhook endpoints automatically every 72 hours. If revalidation fails 6 consecutive times, Zoom disables the webhook. The example also lists warnings that come before that point: a first email notification after 2 failures and a second one after 4 failures.